Jonas runs an agent that pulls exchange rates for a travel agency from an ordinary web API with no MCP server in front of it. So far he has pasted the service's key into the agent's instructions, and he wants to stop doing that.

The Claude API's beta vaults endpoints offer an `environment_variable` credential, whose secret is substituted into the agent's outbound requests. He sends `POST /v1/vaults/{vault_id}/credentials` with three required fields beside `type`: `secret_name` (the environment variable's name), `secret_value` (the secret) and `networking` (the outbound hosts on which it is substituted).

```json
{
  "auth": {
    "type": "environment_variable",
    "secret_name": "RATES_API_KEY",
    "secret_value": "THE_KEY",
    "networking": {"type": "limited", "allowed_hosts": ["api.example.com"]}
  }
}
```

`secret_value` holds 1 to 4096 characters with no control characters. It is write-only and never returned in responses, so Jonas can't read the key back from the vault later.